Before upgrading the Ruby backend of a seed-catalogue shop, a developer has to estimate the work. Nearly every chat turn sent to Claude is a plain hash, and only a few files touch the SDK's message class.

The hashes cost nothing. In Ruby SDK v2, which uses Claude API version `2026-10-21`, messages written as hashes stay exactly as they were:

```ruby
{role: :user, content: "Hello, Claude"}
```

The files that name the class deserve a review. `Anthropic::MessageParam` has become a union, meaning one name that stands for three classes, one for each role:

- `Anthropic::UserMessageParam`
- `Anthropic::AssistantMessageParam`
- `Anthropic::SystemMessageParam`

The beta side has the same structure: `Anthropic::Beta::BetaMessageParam` is a union of its own three classes. Code that builds or inspects instances of these classes is where changes can be needed.